Last quarter, a radio station's claude.ai organization stopped allowing new API keys. Now an Owner wants to hook up the playlist archive through an MCP tunnel in Claude Enterprise and meets **Creating tunnel tokens is turned off for this organization**.

The two events are linked. Both kinds of tunnel token, connect tokens and setup tokens, follow the setting that governs new API keys, so neither can be created while new keys are disallowed. The way forward is to ask the Anthropic account team how to allow new API keys.

The station's existing ad-scheduling tunnel is unaffected for the moment, because tokens that were already issued keep working until they expire. That expiry sets the deadline: the Owner should raise the request before a connect token expires.